**Design note: retry rules for a linked billing integration**

An integration with Claude Platform OAuth linked billing (beta), which bills Claude API usage to customers' own organizations, needs separate retry rules for linking and for billing. These are the rules we adopt.

*Approval link.* A `request_uri` from a pushed authorization request works once and expires 10 minutes after creation. Reusing it or opening it late produces an error on the approval page with no redirect. That looks identical to a person closing the page, because no callback arrives in any of these cases. Our "try again" button always creates a new pushed authorization request.

*Code exchange.* Here a retry is correct. An `unauthorized_client` refusal leaves the authorization code unspent, and the code lives for 5 minutes. After the app's setup is corrected in the Claude Console, we exchange the same code. Saved changes may take a few minutes to reach `auth.claude.com`, so another refusal means waiting and retrying. Once the code has expired, we send the customer through approval again.

*Billed requests.* A `402` or `403` gets no automatic retry, since an identical request fails for as long as the cause lasts. One exception applies: a new connection (the record linking the customer's organization to our user profile) usually works at once but can need about 10 seconds after the exchange. If `user_profile_billing_not_authorized` arrives in that window, we wait until about 10 seconds have passed since the exchange and resend once.

*Fallback.* A refused customer can still be served at our cost. We resend with `bill_to: "self"` in `billing_policy`, authenticated as our operator service account and never with a customer's access token. This path is closed to an organization that Anthropic has limited to billing customers.